**How to watch a running agent: streams, telemetry and webhooks in Claude Managed Agents**

Imagine building a dashboard that shows what a Claude Managed Agents deployment is doing. Three channels can feed it, and each has its own requirements.

**Step 1: consume the event stream.** Managed Agents exposes a stream that carries several event types, so the dashboard's client should tell them apart. Three topics come with the stream. Stream-first ordering is the first. The second is reconnecting and deduplicating events, so plan both together. The third is steering patterns, which matter if the dashboard is meant to influence the agent as well as display it.

**Step 2: surface permission information.** A permission policy is configured per tool and has one of three types: `always_allow`, `always_ask` or `auto`. Custom tools have policies as well. Because `auto` has three outcomes, the configured type alone does not describe what took place. Two event fields are tied to permission policies, `evaluated_permission` and `evaluation`, and the dashboard can display them next to the event they arrive on.

**Step 3: add telemetry.** For observability, Managed Agents exposes logging, tracing and usage telemetry.

**Step 4: receive webhooks.** Register an endpoint, verify the HMAC signature on deliveries, and confirm that the events the dashboard cares about are among the supported event types. HMAC stands for hash-based message authentication code, and signature verification is part of the webhook feature alongside endpoint registration.